`image.pullPolicy` is a value in `cma-values.yaml` for the sandboxes chart of self-hosted Claude Managed Agents on Kubernetes. Left at its default, sandboxes can't start while your image registry is down. Setting it to `IfNotPresent` lets them use images that are already on the nodes. The policy comes with a rule: never reuse an image tag, because nodes would keep running the old image.

```yaml
image:
  registry: us-docker.pkg.dev/my-project/cma
  pullPolicy: IfNotPresent
```